**How do I get only the sessions that are running or idle? Can I ask for two states at once?**

Use the `statuses[]` query parameter on List Sessions (`GET /v1/sessions`, Claude API Managed Agents beta). It accepts four values: `rescheduling`, `running`, `idle` and `terminated`. To match any of several statuses, repeat the parameter once per value:

```bash
curl -g "https://api.anthropic.com/v1/sessions?statuses[]=running&statuses[]=idle" \
    -H 'anthropic-version: 2026-10-21' \
    -H 'anthropic-beta: managed-agents-2026-04-01' \
    -H "Authorization: Bearer $ANTHROPIC_API_KEY"
```

That request returns sessions whose status is either `running` or `idle`. The brackets are part of the parameter name, and curl's `-g` flag stops it from reading them as a pattern.